Players of a text-adventure game gain and lose abilities as they move between rooms, and each ability is a tool that Claude can call. To avoid losing the prompt cache, the developer sends all sixty tools from the first turn and asks Claude to ignore the locked ones.

Mid-conversation tool changes remove the need for that workaround. Released in beta on July 24, 2026, the feature let a request add or remove tools between turns of a conversation while preserving the prompt cache. It covered Claude Fable 5, Claude Mythos 5, Claude Opus 4.8 and Claude Opus 5. Requests must include the beta header:

```
anthropic-beta: mid-conversation-tool-changes-2026-07-01
```

With the header on a Claude Opus 5 conversation, the game adds a lock-picking tool when the player finds the kit and removes it when the kit breaks.